**Keeping a scheduled log short and complete**

Streamed text is a poor place to look for review findings when the Claude Agent SDK is asked for structured output, since such runs tend to say little. In the recorded runs of the Claude Cookbook's scheduled repository reviewer (Python, model `claude-sonnet-5`), both cycles streamed only tool calls. The findings in the log are read from the structured reply's payload instead. For text that does stream, each block is limited to 400 characters (`TEXT_LOG_CHARS`) with a trailing `...` on a cut line, which protects the log from a long reply. The helper doing this is `clip`.

```python
print(f"[{label}] {clip(line)}")
```